# Thinking titles: beta status and platform coverage

A thinking title is a short status line that says what Claude is working on while it thinks. Titles stream during the reasoning, so an interface can show progress through a long stretch in which no answer text has arrived yet.

The feature is in beta and works on select models. On the Claude API, a beta header is the mechanism that gives a request access to experimental features and new model capabilities before they become part of the standard API. The header for thinking titles is `thinking-display-titles-2026-12-01`, and it has to accompany each request that asks for titles.

Titles are reached through the Messages API. On each of the following platforms their status is beta, and they cover all of the models that support the feature:

- Claude API
- Amazon Bedrock
- Claude Platform on AWS
- Claude Models on Google Cloud (Anthropic managed)
- Claude Models on Google Cloud (Google managed)
- Microsoft Foundry

Amazon Bedrock's `bedrock-runtime` endpoint is listed separately, with its own set of models and a caveat about the beta header for Claude 4.6 and earlier models.

Claude Managed Agents does not offer thinking titles. On the Messages API, titles are chosen through the display setting of the `thinking` field. An agent has no `thinking` field, so there is no display setting in which `"titles"` could be selected.